# Troubleshooting: the Claude Code IDE extension isn't installed

**Symptom.** You start `claude` in a VS Code, Cursor, or Devin Desktop terminal and the Claude Code IDE extension is neither installed nor updated.

**Cause 1: your version no longer installs at startup.** From v2.1.318, starting `claude` doesn't install or update the extension. Before v2.1.318, Claude Code did so when started in one of those three editors' terminals, unless `autoInstallIdeExtension` was `false`. To get the extension, leave the editor running, open Claude Code in an external terminal, and run `/ide`.

**Cause 2: the key is off.** The Boolean `autoInstallIdeExtension` decides whether `/ide`, run from an external terminal, installs the extension in a running VS Code, Cursor, or Devin Desktop. Its default is `true`. If `~/.claude.json` contains the following, `/ide` installs nothing:

```json
{
  "autoInstallIdeExtension": false
}
```

Change the value to `true`. Make the edit in `~/.claude.json`, because Claude Code ignores this key in `settings.json`.

**Cause 3: an environment variable skips the install.** When `CLAUDE_CODE_IDE_SKIP_AUTO_INSTALL` is `1`, Claude Code skips the install for that session even though the key is `true`. Check whether your shell sets it.

**If you can't find the toggle in `/config`.** The entry is labeled **Auto-install IDE extension**, and it appears when Claude Code runs inside a VS Code or JetBrains terminal. From an external terminal, edit `~/.claude.json` by hand, or start Claude Code in the editor's terminal and open `/config` there.